**An onboarding checklist with four lines**

A senior engineer hands a new teammate four things to verify in a Claude API travel-booking assistant: that the right blocks are returned to the API, that anything changed partway through a turn respects the rules, that the tool choice setting is handled correctly, and that the code expects thinking in the places where it shows up. The list exists because the assistant calls tools in a loop with thinking turned on. Claude Platform groups these four points under the name thinking with tool use.